**Q: Minimal computer use request to Claude in Python? Need the beta name and tool type.**

The usage example in Anthropic's May 13, 2026 article "Best practices for computer and browser use with Claude" calls `client.beta.messages.create` with the beta `computer-use-2025-11-24` and a tool of type `computer_20251124` named `computer`, running on Claude Sonnet 4.6.

```python
import anthropic

client = anthropic.Anthropic()

response = client.beta.messages.create(
    model="claude-sonnet-4-6",
    max_tokens=4096,
    betas=["computer-use-2025-11-24"],
    messages=[{
        "role": "user",
        "content": [
            {"type": "text", "text": "Click on the Submit button"},
            {"type": "image", "source": {"type": "base64", "media_type": "image/png", "data": b64}},
        ]
    }],
    tools=[{
        "type": "computer_20251124",
        "name": "computer",
        "display_width_px": display_w,
        "display_height_px": display_h,
    }],
)
```

In this code, `b64` is the resized screenshot encoded as base64 PNG. Set `display_width_px` and `display_height_px` to that resized screenshot's dimensions, not your native resolution. The text instruction comes before the image in the content array, an ordering the article says improves click accuracy.